# Questions and answers: where does this Claude Code message point?

Some Claude Code messages point at a rule you wrote, and others point at the machine that Claude Code runs on. These three questions show how to tell which.

**My HTTP hook says `It went directly, not through your proxy`. Where do I start?**

Start with the server. An HTTP hook sends its request to a server, so verify that the hook's server is up and running on your machine. The other route is to read the rest of the message and follow the fix that it gives.

**I added parentheses to an allow rule for an MCP tool. Why does Claude Code complain?**

The message is `Parentheses in an MCP rule work only in deny and ask rules on one tool`, and here the rule itself is at fault. MCP is the Model Context Protocol, through which servers supply tools to Claude Code. Parentheses in an MCP permission rule are valid under two conditions together: the rule is a deny rule or an ask rule, and it applies to a single tool. An allow rule fails the first condition, and a rule covering several tools fails the second.

**The Bash sandbox will not run on my Ubuntu system. Is my settings file broken?**

Read the message before editing settings. If it says `Ubuntu's AppArmor restriction on user namespaces stops bubblewrap here`, the obstacle is in the operating system. AppArmor on Ubuntu limits user namespaces, and that limit can block bubblewrap from running Claude Code's Bash sandbox. Treat it as a Bash sandboxing problem on that machine.